**Briefing: Automations.app's Cafe24 Plugin on the Claude Marketplace**

Among the plugins on the Claude marketplace is one with a Korean title, "카페24 매출·전환율 개선 스킬 - Automations.app". In English the name reads roughly as "Cafe24 sales and conversion rate improvement skills". Automations.app is named as the maker, and the entry carries the label "Anthropic verified".

*What it contains.* The plugin is described in its listing as a set of 10 skills, all in Korean. Their stated purpose is to improve two things for online shopping malls on Cafe24 (카페24): sales, and the conversion rate, meaning the share of visitors who complete a desired action such as a purchase. That purpose is the listing's own claim about the plugin.

*What it checks.* The listing names these areas of a shop as the ones the skills inspect:

- product options and inventory
- order forms and shipping
- Naver Pay (네이버페이)
- coupons
- pop-ups and application forms
- email
- overseas malls
- conversion measurement

The listing gives the total of 10 skills and this list of areas, without saying which skill covers which area.

*How it treats Poptin.* One sentence of the listing concerns Poptin (팝틴). In the original Korean it reads "팝틴은 필요한 경우에만 선택 사항으로 안내합니다." Two conditions are attached: Poptin is suggested only when it is needed, and even then it is presented as an optional choice.